A customer interview tool shortens long chats with a home-made mix of summarizing and deleting. When Claude's earlier reasoning stops verifying, the diagnosis gives only pattern `unknown` with kind `blocks_replaced`, and the developer cannot tell what to search for.

In preserved thinking on the Claude API, the prefix check confirms that the history before a replayed `thinking` block is unchanged. Pattern `unknown` with kind `blocks_removed` or `blocks_replaced` means the history was shortened in a way the API does not name more specifically, or that several edits happened at once.

Treat it as a truncation or compaction problem. Compare consecutive requests to see which messages were removed or replaced. The fixes are the usual ones for those causes: server-side compaction or context editing, simple compaction (a summary plus the new turn, nothing older), or a deterministic, recorded strip of the retained turns' thinking.